Yusuf, a data analyst on an infrastructure team, wrote a query to find laptops that keep old transcripts for the wrong number of days, and his numeric comparison gives odd results. The cause is the data type. In Claude Code's `retention_sweep` OpenTelemetry event, which reports on the sweep of local transcripts, `period_days` and the counters arrive as strings. He has to cast them to numbers before comparing.

After that fix, two signals show a machine that is not applying the `cleanupPeriodDays` value from managed settings. One is `used_default` holding `"true"`. The other is a `period_days` that differs from the managed value. Either one is enough, so Yusuf's query should flag a machine when one of them holds.